**Q: We're adding a second workspace to Enterprise Frontier Safeguards on Claude Platform on AWS and reusing the bucket our first workspace writes to. Fresh files keep arriving under `slab/`, so the new workspace must be working?**

Those files don't prove it. With Enterprise Frontier Safeguards (EFS, in beta), the usual check is to send test requests and watch for new objects under `slab/` or `safeguards-data/slab/` in the bucket chosen under **Sealed Safety Data storage**. When another workspace already sends data to that bucket, new objects don't show that the second workspace's bucket selection took effect.

For a shared bucket like yours, ask your Anthropic account team before you send real traffic to the new workspace.